**I assumed that archiving one of our MCP tunnel certificates would wipe it out completely. Is that what happens?**

No, the record survives. When you call the Claude Admin API's Archive Tunnel Certificate endpoint (`POST /v1/organizations/tunnels/{tunnel_id}/certificates/{certificate_id}/archive`), the certificate is taken out of the set of certificates that Anthropic trusts for that tunnel. The certificate record itself is retained, and the example response shows it with an `archived_at` timestamp. Archiving therefore changes what Anthropic trusts without deleting the record. This endpoint is beta and deprecated; `/v1/tunnels` on the Claude API supersedes it, and it will be removed after a migration window.